**Which SDKs have the browser and computer toolset classes?**

*Quick check: which languages, and are they GA?*

Python and TypeScript, and no, both are in beta. The browser toolset class, which connects Claude to a web browser through the browser use tool, is available in the Anthropic Python SDK and the Anthropic TypeScript SDK. The computer toolset class, which connects Claude to a desktop through the computer use tool, has the same beta status and ships in those same two SDKs.

That means your choice between a browser agent and a desktop agent doesn't force a choice of language: either toolset can be used from either SDK. Whichever you pick, you supply the driver that operates the browser or desktop.